**Questions and answers: MCP transports and messages**

*What does "transport agnostic" mean in the Model Context Protocol (MCP)?*

It means that an MCP client and an MCP server can communicate over different protocols, depending on the setup. The MCP server is the component that provides tools, and the MCP client is the component an application uses to reach them.

*Which arrangement is the most common?*

Most often, one machine hosts both the MCP client and the MCP server, and they talk through standard input/output. An application's server holding an MCP client that speaks to a locally running GitHub MCP server is an example.

*Is standard input/output the only choice?*

No. HTTP, WebSockets and various other network protocols can also connect the two. The same MCP server role, such as providing GitHub tools, can be reached over WebSockets.

*What travels over the connection once it is established?*

The client and server exchange specific message types, which the MCP specification defines. The main ones are `ListToolsRequest` and its reply `ListToolsResult`, plus `CallToolRequest` and its reply `CallToolResult`. The client sends the requests and the MCP server returns the results.

*How do transports and message types differ?*

A transport is the channel between the client and the MCP server, such as standard input/output or HTTP. A message type is what gets sent across it, such as a request for the tool list or a request to run a tool.